`html` and `pdf` are two `Attachment` kinds that scroll inside a hillclimb eval report (claude-api skill, state schema v2), where an `Attachment` is an artifact displayed in `report.html`. With `kind: "html"`, the content loads in an iframe that is sandboxed and scrollable. With `kind: "pdf"`, the document appears in a scrollable embed that relies on the browser's native viewer.

```json
{ "kind": "pdf", "ref": "inputs/manual.pdf" }
```